A reviewer that has a fixed role, the platform's built-in tools and a way to request a test run is defined in one TypeScript call in Claude Managed Agents (beta). The role is `system: "You are a senior code reviewer."`, the model is `claude-opus-5-6` and the name is "Code Reviewer". Built-in tools come from an `agent_toolset_20260401` entry with `default_config: { enabled: true, permission_policy: { type: "auto" } }`. The test run is a `type: "custom"` entry named `run_tests` in the same `tools` array. All of it is passed to `client.beta.agents.create()`, once, during setup.